**`~/.claude-science` and a moved data folder under WSL**

`~/.claude-science` is the default data folder of Claude Science in the Ubuntu home folder under Windows Subsystem for Linux (WSL). If you moved a data folder to that path and Claude Science then opens without your work, the moved folder went inside `~/.claude-science` and kept its name. Don't move it again, and contact Claude support. The standalone Claude Science app has closed: access ended on December 16, 2026 (January 8, 2027 for Enterprise), and Claude Science is now in Claude.